"I already said go ahead, and my settings say to proceed. Why am I being asked again?" A senior partner had requested a review document with stress figures, and was surprised by a question about saving holdings to her library.

The `/pre-meeting` skill of Anthropic's Claude for Financial Advisors plugin lists four things that do not count as agreement to save a portfolio in the portfolio analytics platform (for example BlackRock Advisor Center): asking for the prep, a "go ahead" given before the request that doesn't mention saving, asking for risk or stress figures before being told they need a save, and a standing instruction in the advisor's settings. In each case Claude is told to ask. A saved portfolio stays in the library because the plugin cannot delete one, so the skill wants her own words, in this conversation, agreeing to a save.